**Q: Any actual data on effort switches breaking Claude's prompt cache, or is that just theory?**

There is a measurement. A probe run against the raw Claude API, on a current top-tier Claude model, compared conversation turns that changed the top-level effort setting with turns that kept it. The full prompt prefix was billed again on 3 of 3 effort switches. Across 9 continuations at the same effort, that happened on none.

The result matches the mechanism: on the Messages API, top-level effort shapes the rendered prompt, so a mid-conversation change can invalidate all or part of the cache. To see what your own model does, run a similar probe and watch `cache_read_input_tokens` around each switch.